The `/demand-draft` skill in the litigation-legal plugin of Anthropic's claude-for-legal repository tells Claude how to draft a multi-lot goods breach letter. U.C.C. § 2-612 is the primary framework, with § 2-711 and § 2-712 (cover) cited as remedies. A `[SIGNER NOTE:]` block above the draft asks the signer to confirm that the delivery structure supports installment-contract characterization. When the intake leaves that structure unclear, Claude is to flag the question rather than silently assert that § 2-612 applies:

```
[VERIFY: is this an installment contract under § 2-612, or a single-delivery contract split into lots by shipping convenience?]
```